**Briefing: results Caylent reported with Claude**

Caylent is an AWS cloud consultancy, and Caylent Accelerate is its agentic delivery system built on Claude. The figures below are those reported in Anthropic's case study of the company.

| Area | Reported result |
|---|---|
| Arborgold database migration | About 220 hours instead of roughly 2,600 by hand, reported as a 90% cut in engineering hours |
| Arborgold translation speed | Active procedures translated 66% faster than with general-purpose AI tools tried without Accelerate |
| Arborgold costs | Projected database costs down 77% |
| Four additional database migrations | 58% to 82% faster |
| Global enterprise SaaS customer (one of the four) | 58% faster migration and $600,000 in annual licensing eliminated |
| Cloud operations | 70% of remediation work expedited, mean time to resolution cut by 40% |
| Pre-sales environment analysis | Reduced from weeks to hours |
| Internal adoption | More than 85% of the 900-plus-person company using Claude daily |

**Reading the numbers.** The 77% figure for Arborgold is a projection of database costs. The 66% figure compares Accelerate with other AI tools, while the 90% figure compares it with manual translation.

**Pre-sales use.** Caylent runs Accelerate before a contract is signed. Within hours it delivers a complexity breakdown, a time estimate and projected savings, which gives the first sales conversation evidence to start from.

**Internal use.** The team said Caylent became its own first customer before it built anything for anyone else. DevBench, Caylent's internal harness for large engineering backlogs, compresses hundreds of hours of effort into 10 to 20, according to the company.